**Viberate music data**

Viberate music data is a plugin listed in the Claude marketplace on claude.com, at claude.com/marketplace/plugins/viberate. Its job is to bring music industry data inside Claude, and its listing names four subjects in its one-line summary: artists, tracks, festivals and charts. The listing page carries an "Add to Claude" link and a list of 23 tools that the plugin supplies, among them `search_artists`, `get_track_chart` and `get_festival_lineup`.